**Analyzing, visualizing and contextualizing expression differences**

Finding out how gene expression differs between two groups of samples, seeing those differences in a chart, and learning how they fit with existing science are three tasks that one conversation can cover. A researcher begins by sharing the genomic dataset and explaining what is worth exploring in it. Claude then handles the differential expression analysis, produces the visualizations, and can run searches of scientific databases that give the results context.